**My Claude Managed Agents scheduled run started a few minutes away from the time shown in `upcoming_runs_at`. Bug?**

Probably not, provided the gap was no more than 9 minutes. In a scheduled deployment (beta), `schedule.upcoming_runs_at` shows the exact times your cron schedule defines. Actual execution applies jitter, a small timing offset, to distribute load. The jitter can reach 15 percent of the interval between runs, with a floor of 5 seconds and a ceiling of 9 minutes. For a schedule that fires every 10 minutes, 15 percent works out to 90 seconds. For a weekly job, the 9-minute maximum is the limit that applies.